**Storing both keys in `.env`**

A Python project that calls the Claude API and also generates embeddings through VoyageAI keeps two credentials in its `.env` file, one line for each provider:

```bash
ANTHROPIC_API_KEY="MY_KEY"
VOYAGE_API_KEY="MY_KEY"
```

Each `MY_KEY` is a placeholder for that provider's own key. The first line is for Anthropic. The key obtained from the separate VoyageAI account belongs on the second line, under the name `VOYAGE_API_KEY`.